Sending a nightly job's whole workload to a Claude model at once can bring 429 errors, so such jobs should begin slowly and space requests evenly. If the errors arrive anyway, pause for at least the number of seconds in the `retry-after` header, settle at a traffic level that succeeds, and add no more than one step (the allowed increase over recent peak usage) each minute. This is the recovery procedure for a Claude API ramp limit, the cap on growth in token usage.